**I've always assumed Claude artifacts were a niche feature that a few thousand hobbyists played with. Is that about right?**

No, Anthropic's own figures are much larger. In its artifacts announcement of June 25, 2025, Anthropic said that millions of users had created over half a billion artifacts since the feature launched. Artifacts are the shareable apps, tools and games that people make by describing an idea to Claude, and Anthropic described the range of what had been built as running from productivity tools to educational games. That count is Anthropic's claim as of June 25, 2025.